**How do I list our Zoom Phone numbers, look at or edit one of them, and add BYOC numbers over the API?**

Four Zoom Phone API operations cover this, all under the Phone Numbers tag in the reference bundled with the Zoom plugin in Anthropic's knowledge-work-plugins repository. `GET /phone/numbers` lists phone numbers (`listAccountPhoneNumbers`). For one number, use `/phone/numbers/{phoneNumberId}`: GET reads it (`getPhoneNumberDetails`) and PATCH updates it (`updatePhoneNumberDetails`).

BYOC phone numbers are added on a separate path, with `POST /phone/byoc_numbers` (`addBYOCNumber`). Prefix each path with the base URL `https://api.zoom.us/v2`. Zoom defines scope names per operation, so the reference advises checking the API Hub operation page for the exact scopes before you implement.